Halfway through typing a long request about a tricky database migration, Kwame realizes he would prefer a different model to handle it. He has already written three careful paragraphs into Claude Code, Anthropic's agentic coding tool for the terminal, and wants to change the model right then, while still composing.

Claude Code 2.0.65 added the ability to switch models while writing a prompt. The keyboard shortcut depends on the operating system. On Linux and Windows it is alt+p, and on macOS it is option+p.

Kwame uses a Linux workstation at the office and a Mac at home. At work he presses alt+p in the middle of his prompt, and at home he presses option+p for the same purpose.